`VideoClient` in the Zoom Video SDK for Web exposes its feature clients, the objects for capabilities such as chat and recording, through getter methods. `getCommandClient()` returns a `CommandChannel`, `getRealTimeMediaStreamsClient()` returns the RTMS client, and `getLoggerClient(options?)` accepts optional options. The Zoom plugin's API reference pairs each getter with its return type:

```
getChatClient()                  -> ChatClient
getCommandClient()               -> CommandChannel
getRecordingClient()             -> RecordingClient
getLiveTranscriptionClient()     -> LiveTranscriptionClient
getLiveStreamClient()            -> LiveStreamClient
getSubsessionClient()            -> SubsessionClient
getWhiteboardClient()            -> WhiteboardClient
getBroadcastStreamingClient()    -> BroadcastStreamingClient
getRealTimeMediaStreamsClient()  -> RealTimeMediaStreamsClient
getLoggerClient(options?)        -> LoggerClient
```